When a member deletes their account on a fitness-tracking service, the backend should cut every remaining link to the Claude account they logged in with. It revokes a token saved from the member's very first login, yet the newer tokens keep working.

The age of the token explains it. With signing in with Claude (in beta), a sign-in that includes the `offline_access` scope makes a sign-in connection between the person and the app. A token from before the person's latest sign-in with `offline_access` doesn't end that connection.

To end the connection and all of its access and refresh tokens, the service sends a revocation request whose `token` is the connection's newest refresh token, or the access token that came with it. Each refresh replaces the refresh token, so the service needs the one from the most recent response.